There's a typo in a caption buried several levels deep in a museum exhibit one-pager, and Tomás, the education coordinator, prefers to fix it from the keyboard.

His one-pager was made in Claude Design, where an artboard on the canvas holds layers (text, shapes, images) and layers can hold other layers. Once he is inside the artboard, these keys get him to the caption:

- Tab and Shift+Tab move between layers.
- Home and End go to the first and last layer.
- Return (Enter on Windows) moves inside a layer that holds other layers. On a text layer, it starts editing.
- Shift+Return (Shift+Enter on Windows) goes up one level.

After correcting the caption, Tomás presses Escape or Tab to end the edit. As he moves, the editor tells screen readers what's selected and its position, such as 1 of 5.